**Continue to GitHub Enterprise** is the button in Claude Code's guided GitHub Enterprise Server (GHES) setup that sends the browser to the GHES instance with an app manifest already filled in. There the Owner reviews the configuration and clicks **Create GitHub App**. GHES then redirects back to Claude, and the app credentials are stored automatically. The setup is available on Team and Enterprise plans.